`invalid credential` in a Claude Enterprise MCP tunnel client's log has five causes:

* **Connect token from another tunnel:** Replace it. Revoke the old one on the other tunnel's page only if no install there uses it.
* **Tunnel ID differs from the tunnel's page:** Correct the wrong tunnel domain or ID.
* **Archived tunnel:** Archiving is permanent, so create a new tunnel.
* **Research preview tunnel for chart 2 or earlier, marked "This is a beta tunnel":** Upgrade from research preview.
* **Plan or compliance configuration rules out tunnels:** Contact your Anthropic account team.